One question sorts any cost-saving change on the Claude API: does the bill go down while output quality stays where it was, or is some intelligence given up in return for the saving? A change that leaves quality intact, such as batch processing, is called a free win. A change that trades intelligence against money, such as adjusting effort, is called a tradeoff. Cost levers divide into these two groups.